At the moment an Anthropic reviewer views a customer's covered prompt or response in an internal tool, the tool itself emits an event. This happens per view, and it applies to the internal tooling at Anthropic that is able to reach the covered content. The principle being served is that human views of covered content are recorded. It is one of the design principles of Access Transparency, the Claude Platform feature that eligible customers read through the Compliance API.